**A custom period that can shorten retention but not extend it**

In most Claude Enterprise organizations, a finite custom conversation retention period for chats or all data replaces the 6-year default for Compliance API local session content (sessions on users' machines) in either direction. One group of organizations works differently. There the 6-year default is absent, storage runs 30 days from capture, and a custom period matters only when it is shorter than that. This rule covers organizations with HIPAA readiness enabled.